**Tracking a Claude Code agent's Slack trigger word**

A Claude Code agent in Slack either has a trigger word or responds to plain "@Claude" mentions. The Compliance API activity feed shows the outcome whenever an update changes this setting. A non-empty string is the new trigger word. An empty string indicates that bare "@Claude" mentions now get the agent's response. If the field is absent, the update did not change the trigger word, so absent and empty carry different meanings. The field is `slack_alias`, found on activities of type `ccr_agent_updated`.